# Do template-based Claude artifacts need different keys to enter and leave?

A keyboard user who opens one new Claude artifact built from a template, and another built without one, enters and leaves both in the same way. As long as each is opened from a conversation, the shared artifact panel navigation applies: Tab inward, Escape outward. Two cases differ. Legacy artifacts (with view-code, copy, or download controls atop the panel) can't be exited from their content with Escape, and an artifact on its own page from the Artifacts tab has no panel to close.